Retry logic for plugin version uploads in the Claude Enterprise Plugins API should not treat every conflict alike. A conflict caused by a concurrent upload or served-version change calls for a short wait and another attempt, and it arrives as a `409` lacking an `error_code`. A naming clash needs action instead: when a library-marketplace plugin's new version adds a skill named like an organization skill, you rename it or remove the organization skill in claude.ai. That second `409` carries `skill_name_taken`.